`type`, `key` and `hold_key` are the keyboard tools of the Anthropic Python SDK's beta computer toolset, `computer_toolset_20260801`. Disabling all three does not stop key presses. The `text` of a click, scroll or drag still reaches your driver, and that value can press any key. Your `confirm` callback, which the SDK asks before each call, should therefore ask about those calls too.

```py
import json
from anthropic.tools.computer import BetaComputerConfirmContext

def confirm(context: BetaComputerConfirmContext) -> bool:
    if context.member not in {"type", "key", "hold_key"} and not getattr(context.input, "text", None):
        return True
    return ask_user(f"Allow {context.member}?\n{json.dumps(context.input.to_dict(), indent=2)}")
```

`ask_user` stands for your own prompt.